**I fixed what broke my second tunnel client during a connect token replacement (Claude Enterprise MCP tunnel, Docker Compose). Do I pick up at the scale-to-two command?**

Start again from the first step, which stores the new connect token in `data/connect-token`. If you put the old token back in that file while working on the problem, a second client started now would read the old token.

Run the whole switch in one shell from the deployment directory. Make sure your secrets manager holds the old token, then store the new one. Start the second tunnel client, and remove the old client only once the new one logs `relay authenticated`. Keep the old token in your secrets manager until an Owner revokes it.